Suppose a task needs Claude to create a script, view it, edit a line, and then launch it from a shell, all within one Claude API request. Creating, viewing and editing are file operations, and launching it is a Bash command. Adding the code execution tool provides both capabilities automatically, and Claude can mix them in any combination. Whether the tool is used at all depends on Claude's own evaluation of whether code execution would help with the question.